**Q: So I want a link in my Slack post with nice readable words instead of a long address, and my fingers automatically type square brackets and parentheses. What's the proper way to write it?**

Put the URL and the display text inside angle brackets, separated by a pipe character:

```
<url|display text>
```

This is the link form in mrkdwn, the markup syntax that Slack uses in place of standard Markdown. The address comes first, and the words that readers see come after the pipe. The slack-messaging skill, which belongs to the partner-built Slack plugin in the anthropics/knowledge-work-plugins repository, lists the Markdown form `[text](url)` as a common mistake and says not to use it for Slack links.